**A teammate suggested allowing `0.0.0.0/0` in our tunnel proxy so we stop seeing IP errors. That's safer than turning validation off, isn't it?**

It has the same effect. IP validation is how `mcp-proxy` in the Claude Enterprise MCP tunnel stack protects against server-side request forgery, and either `0.0.0.0/0` or `disable_ip_validation` removes that protection.

When the proxy logs `IP validation failed` for an MCP server, first decide whether the address is legitimate. A typical legitimate case is an address in a Kubernetes Service range that falls outside RFC 1918 private space. If so, leave IP validation on and add the narrowest range that covers it to `upstream.allowed_ips`. If the address isn't legitimate, don't allow it.